Live sharing is a Claude Data feature that governs what colleagues see when they open a shared dashboard. People in the same organization see results from the connections of the person who shared it, even if they don't have access to the data source behind the dashboard. Its scope is limited: live sharing covers just the queries the dashboard needs. Anthropic's Claude changelog announced it as generally available, out of beta.